**Q: I'd like to sanity-check my run of the RAG example in "Claude with Amazon Bedrock". What did the course's sample question retrieve?**

In that Claude Academy course's RAG (Retrieval-Augmented Generation) example, the query was "What did the software engineering dept do last year?". The Python code embedded it and asked the custom `VectorIndex` store for two results:

```python
user_embedding = generate_embedding("What did the software engineering dept do last year?")
results = store.search(user_embedding, 2)
```

The sample report's software engineering section was the most relevant match, with the lowest cosine distance, 0.71. The methodology section came second at 0.72. Cosine distance measures how far a chunk's embedding is from the query's embedding, so the lower figure indicates higher similarity.